**When billing stops after an account edit**

Two symptoms in a Linked billing (beta) app with linked customers point to the same place in the Claude Console. If customers' OAuth access tokens no longer bill, someone may have selected a different service account as the app's operator. If nothing bills as the app at all, that service account may have been archived. Each outcome follows from an edit to the operator service account: a change halts the customers' tokens, and an archive halts everything.